**`access_denied` or `user_profile_already_linked` for the same profile problem**

`access_denied` and `user_profile_already_linked` overlap in one situation in Claude Platform OAuth linked billing (beta): the app sends a user profile already linked to a Claude organization that the person can't approve for. `access_denied` results when the approval page has no organization to offer and the person returns to the app. The app might get `user_profile_already_linked` instead, so either code can stem from this cause.